# Questions and answers: Claude Tag Bundle repository limits

These answers cover Update Bundle Repositories in the Claude Tag API, which is in beta (header `experimental-claude-tag-2026-10-21`) and limited to Claude Enterprise organizations. A Bundle keeps two repository lists, one for write access and one for read-only access.

**When are the limits enforced?**
Only on updates that add an entry, meaning one that a current read doesn't return in the same list. Going over any limit returns `400` with `repository_limit_exceeded`.

**What are the numbers?**

| What is counted | Maximum |
| --- | --- |
| Distinct entries in a list being added to | 1,000 |
| GitHub organizations and personal accounts where the Bundle has access | 32 |
| Individually named write-access repositories per organization or personal account | 5,000 |
| Read-only repositories per organization or personal account | 5,000 |

**How much room does `acme/*` use?**
One entry of the 1,000, because each `owner/*` entry counts once.

**My lists show fewer than 32 owners. Why was the update refused?**
The limit of 32 and both limits of 5,000 include access that the lists leave out. Examples are a personal account's repositories and access to a GitHub organization that was disconnected. A read doesn't show that access, yet it counts.

**Can a list be longer than 1,000?**
Yes, when the Bundle was filled in claude.ai. The API will return such a list, take it back, and let you remove entries from it.

**How do I add to that long list?**
Cut it to 1,000 distinct entries in the same request that makes the addition.